**Q: I'm adding a feature to the Browser Use Demo in claude-quickstarts. A colleague told me the project expects coverage to stay above 95%. Is that so, and is anything else expected of me?**

Your colleague is right. The test README of Anthropic's Browser Use Demo asks contributors to maintain more than 95% code coverage. That is one of five requests that apply when adding new features or refactoring:

1. Add corresponding tests for new functionality.
2. Ensure all edge cases are covered.
3. Run the full test suite before committing.
4. Maintain >95% code coverage.
5. Update the test README if the test structure changes.

This command runs the full suite and produces a coverage report at `htmlcov/index.html`:

```bash
pytest tests/ --cov=browser_tools_api_demo --cov-report=html
```